**I'm a clinical researcher and have honestly never used a chatbot. I assumed the Claude Academy course for scientists was aimed at computational people who already code. Would I be lost?**

No, you are part of the intended audience. AI Fluency for Scientists (beta), a Claude Academy course, is written for working scientists in the life sciences, and that covers bench, computational and clinical scientists alike. It requires no AI experience. The lessons are short, each taking 2 to 7 minutes, and most of them are hands-on exercises in Claude, so you learn mainly by trying things in Claude yourself. Someone who is starting from zero, as you are, meets the entry requirements.